**What are my options for the budget value on a paused session?**

*Experienced with the API, first time with budgets. A Claude Managed Agents session is stuck at `budget_reached`. Can I drop the limit entirely, and if I keep one, what number qualifies?*

Both routes work. To remove the limit, update the session's budget with:

```json
{ "budget": null }
```

To keep a limit, change the budget to a value above the consumed list cost, which is the cost the session has tracked so far. That consumed figure is the bar to clear, not the previous cap: the new value may be higher or lower than the old one. The `session.usage` event that arrives just before the session's budget idle reports the figure as `list_cost`. Once either update is accepted, the paused work resumes automatically.